Nadia runs the support chat for an online furniture store. Every customer question goes to Claude through the Claude API together with the store's full returns policy. The policy is about 3,000 tokens and a typical question is about a dozen, so nearly all of her input is the same text sent again and again.

Prompt caching in the Claude API fits this pattern. It lets an app reuse long text that accompanies every request. Nadia puts the policy at the start of the request, marks its end with a `cache_control` field, and places the question after it. Later requests that begin with exactly the same text read the policy from the cache. They are quicker to process and pay a fraction of the normal price for those tokens. The cached text must meet the model's minimum length, and the cache expires after five minutes without use.